`managed-agents-2026-04-01` and `agent-memory-2026-07-22` are mutually exclusive on a Claude Managed Agents memory store request. Sending the pair produces a `400` error on the Claude API, on Claude Platform on AWS, and on Claude Models on Google Cloud (Anthropic managed). If your code sets beta headers explicitly, substitute `agent-memory-2026-07-22` for `managed-agents-2026-04-01` on memory store calls; don't append it as a second beta. Amazon Bedrock has a different rule, where these calls keep `managed-agents-2026-04-01` only. Memory stores are the beta feature for agent memory across sessions.